In Anthropic's cwc-workshops GitHub repository, the eval-audit-and-sweep skill's `audit.md` has Claude suggest two practices whatever an eval audit finds. The first treats the eval as a living suite maintained like a test suite: failure modes found in production become new cases, saturated items are retired or hardened, and the grader is re-calibrated when it drifts. The second has a strong model read the tasks, the rubric and a handful of graded transcripts and say where a reasonable person might disagree with the label. Scaled up to one judgement per task, it yields a shortlist for human review, not a substitute for it.